An equity research director has spent months getting his sector analysts to share one written set of methods for Claude, and now everyone runs the same ones. He asks what the firm must do before Claude can take on more.

His team matches "Team workflows", the second level of the AI maturity curve in Anthropic's guide "The AI Investment Firm". At this level, the team's expertise is written as skills and plugins that everyone runs. The guide lists three things the firm does to move up. It connects Claude to the team's systems. It records baselines. It builds evals, meaning evaluations of the agent's work, from the team's real work. Evals matter later too: the guide says a process moves to its next stage once they indicate that the agent's work has met the standard set by the owner.